# How to Upgrade an Individual Claude Account to the Team Plan

These steps are for someone who already has a Claude Free, Pro or Max account on a work email address. If you are starting a new Team organization instead, go to claude.ai/login, enter your work email, follow the onboarding prompts, and select the Team plan.

1. **Sign in** to the Free, Pro or Max account that uses your work email.
2. **Visit claude.ai/upgrade** and follow the steps to create your Team.
3. **Look for the "Keep your personal account separate" checkbox.** When it appears, the default is an in-place upgrade: your existing organization becomes the Team organization, its organization ID stays the same, and some of your content carries over.
4. **Decide on the checkbox before you complete the upgrade.** Content moved into an organization can't be moved back to a personal account. Checking the box sets up a new workspace for the team, keeps your individual subscription active, and leaves your chats, projects and personal data in your personal account.
5. **Complete the upgrade.**

If you upgraded in place, check two things afterward:

- **Your refund.** An individual Pro or Max subscription is cancelled automatically, and the unused portion of the billing period is refunded on a prorated basis. The refund usually shows up immediately, although it can take a few days after your Team payment clears.
- **Your projects.** Public projects in the account turn private once the upgrade is complete. As a project's owner, you can open its Share menu and give other people in your organization access.